A page titled **Risk detection** is where self-hosted Claude Managed Agents reports what the risk detection feature costs. An administrator who opens it sees the cost of the last check that completed, a check being one run in which sessions get reviewed through calls to Claude Haiku 5.5. When the most recently finished run is the first check, the figure reflects reviews of sessions from the last 28 days. When it is a daily check, the figure reflects reviews of new and changed sessions.